Counsel at a software company has two related lawsuits that a court merged, and she needs to record how the smaller one ended, though nobody won or paid.

The matter-close skill in the litigation-legal plugin of Anthropic's claude-for-legal repository offers seven resolution types, each with its own details. Hers is `consolidated`: merged into another matter, with the parent matter's slug (its short identifier) supplied.

The others are `settled` (counterparty, dollar amount, structural terms), `dismissed` (with or without prejudice, and by what mechanism), `judgment-for-us` (stage and appeal exposure), `judgment-against-us` (stage, appeal status and exposure crystallized), `withdrawn` (by the counterparty, with the circumstances) and `other` (with an explanation). The chosen type becomes the matter's `outcome` value in `_log.yaml`, the matter log.